**We don't use GitHub. Which resource type attaches our repo in self-hosted Claude Managed Agents?**

All I've come across is `github_repository`, which sounds GitHub-only, so I've been hunting for a generic one.

**Answer:** Use `github_repository`. Despite its name, that resource type works for any Git host in self-hosted Claude Managed Agents. When you create a session, add a `github_repository` resource with two things: the repository's HTTPS URL and an access token. The host must be one you allowed in `git.allowed_hostnames` in the server's settings file. The requests described in the Accessing GitHub guide for Claude Managed Agents also work on your self-hosted server, including the ones for token rotation.